# Team memo: replacing two Compliance Access Keys

We are reviewing two keys that call the Claude Compliance API. Both are Compliance Access Keys (`sk-ant-api01-...`), whose scopes cannot be edited after creation.

**Key A, used by the settings sync: replace it.** Its only scope is `read:compliance_org_settings`, which is retired and authorizes no request. Every call it makes to `GET /v1/compliance/organizations/{organization_id}/settings` returns a 403 `permission_error`. The endpoint wants `read:compliance_org_data`, the scope shared by the organization endpoints, and its error also names `read:org_audit` as acceptable. The retired scope cannot be selected or granted on a new key. The order of work is:

1. Create a Compliance Access Key with `read:compliance_org_data` selected.
2. Move the sync to that key.
3. Delete Key A.

Any of our keys that already has `read:compliance_org_data` needs no change.

**Key B, used by the project cleanup: check its reach first.** Key B is an older key that works across all organizations. Most such keys, along with keys created at admin.claude.com, can delete projects in the new projects experience in any organization under the parent organization. A Compliance Access Key created in claude.ai after June 2026 is narrower, because it deletes those projects only in the organization where it was created.

A key that can delete only in its own organization, when aimed at a project held elsewhere, gets a 403 with no error code. The message starts with `Your API key can delete this kind of`. The fix is to resend with a key that covers only the project's organization. That response can also appear when an earlier call has already deleted the project, so the cleanup job should not treat it as proof that the project survives.